A skill in Claude is a set of written instructions that Claude opens when a job calls for it, and its owner can read it, question it and trim it. That is possible because every line in the file is something the user could have typed themselves. When trimming, the standard is to keep only what a colleague would need to do the job.